SDK tracing and API tracing on Claude Platform differ in which clients their OpenTelemetry traces cover. SDK tracing is limited to clients that use the Anthropic SDK. API tracing covers any client that calls the Claude API, and that includes the OpenAI SDK. When both are set up, coverage likewise extends to any client, the OpenAI SDK among them.